Code that assumes fields other than `type` exist can break when an Inference hooks frame carries a variant it has never seen. For AI security servers serving Claude Enterprise organizations, this applies to labels of unfamiliar type and to future actor kinds, both of which guarantee `type` alone. Today every actor is a `"user"`, but servers must accept other values without rejecting the request. The field to branch on is `actor.type`, the discriminator of the `actor` union.